Handsontable Skills, a plugin in the Claude marketplace, includes two skills. One is named `handsontable` and covers Handsontable DataGrid, a JavaScript data grid with spreadsheet-like UX. The other is named `hyperformula` and covers HyperFormula, a headless, open-source TypeScript spreadsheet calculation engine. Both names appear in lowercase under the "What's included" heading of the plugin's page.